Bookkeepers using Greta's accounting assistant keep asking whether it has frozen, because the chat window shows nothing while the Claude API agent behind it thinks. For an agent that someone follows on screen, the recommendation is to show something during that time, and there are three ways.

Setting the thinking `display` field to `"summarized"` streams a readable summary of the thinking. The `"updates"` value, in beta with the `thinking-display-updates-2026-08-18` header, hides the reasoning and returns the progress notes that Opus 5.5 and Sonnet 5.5 write between tool calls. A status line naming the running tool, such as "Searching the ledger…", needs no API setting at all.

Sonnet 5.5 has a different route: `thinking: {"type": "between_tools"}` skips the up-front think instead of showing it. It works only at `high` effort or below and can cost accuracy, so Greta should check her evals first.